**After upgrading the TypeScript SDK, my tool runner's requests carry a `thread` field that I never added. Is that a bug?**

No, it's the default. In SDK releases that ship the message thread helper (TypeScript `@anthropic-ai/sdk` 1.2.0 or later, Python `anthropic` 2.2.0 or later, among others), the beta tool runner uses a message thread on platforms that support threads. Message threads are a beta Messages API feature: the server holds the conversation briefly, so each turn of the tool loop uploads only new messages.

The runner's thread uses the `continue_unthreaded` behavior. After a `thread_unsupported_request` error, it re-sends that turn, and every later turn, without `thread`. One limit comes with the default: on a thread, `system` and `tools` can't change between turns. To opt out, create the runner with `toolRunner({ ..., thread: false })`.